# How to take one plugin off a Claude Tag Bundle in Python

Suppose a team no longer wants a plugin in its Slack channels. The plugin is loaded by a Claude Tag Bundle, which gives Claude tools wherever the Bundle is attached in Slack. The Claude Tag API (beta, Claude Enterprise organizations only) lets you get a Bundle's plugins and update them, and those two operations are all that the Bundle plugins endpoints provide. A removal combines `retrieve` and `update`:

```python
import anthropic

client = anthropic.Anthropic()
bundle_id = "capp_011CZkZjLP1cWxj5EtMmdgbq"
unwanted = "plugin_01Mr2wP7sU3aJ8vX5cY6nS9t"

current = client.beta.organization.claude_tag.bundles.plugins.retrieve(bundle_id)
keep = [p for p in current.plugin_ids if p != unwanted]

if keep:
    result = client.beta.organization.claude_tag.bundles.plugins.update(
        bundle_id,
        plugin_ids=keep,
    )
    for plugin_id in result.plugin_ids:
        print(plugin_id)
```

Put an Enterprise Admin API key in `ANTHROPIC_API_KEY`, with `read:claude_tag` for the read and `write:claude_tag` for the change. The script skips the empty case, because an empty list removes every plugin and the rules for plugin updates define how to send one.

**Read immediately before you write.** An update replaces the whole list, so a plugin added in claude.ai after your read gets removed. An update can also end a running session and start a new one in its place.

**Think about the way back first.** Restoring the plugin is an addition, and additions are governed by the Claude Tag Bundle rules and limits: which plugins can be added, entry rules, and limits. The API can't add some removed plugins back, such as one that's limited to a group of members.

**Remember what else this key can do.** The same `update` call with an extra ID adds a plugin, and `write:claude_tag` is the only permission required. The new plugin's hooks and MCP servers would then run in the Bundle's sessions.